**Why MCP can change while its version string stays the same**

Someone tracking the Model Context Protocol (MCP) may notice that the protocol has been updated while its dated version string has not moved. That is intended. So that improvements can arrive step by step without harming interoperability, MCP keeps the same version identifier through any change that remains backwards compatible. The `YYYY-MM-DD` identifier points to the last date on which backwards incompatible changes were made.